**GitLab plugin for Claude Tag**

A GitLab plugin, if the organization's plugin marketplace includes one, pairs with Claude Tag's GitLab connector so that Claude knows how to call the GitLab API. An admin adds it on the **Skills and plugins** tab (https://claude.ai/admin-settings/claude-tag?access=plugins). The plugin is optional: the connector, which holds the access token, works without it.